**Worked example: retiring secrets from a Claude Managed Agents vault**

A team runs sessions on Claude Managed Agents (beta) and attaches one vault to them through `vault_ids`. The vault is where Anthropic manages the team's credentials, each of which is a separate secret. The team has stopped using one integration and wants to retire its secret. Later it plans to retire the whole vault.

**First decision: which level?** Retiring one secret is an operation on a credential, so the path includes both IDs. Retiring the container is an operation on the vault, and only `vault_id` is needed.

**Second decision: which operation?** At each level the API offers delete and archive as distinct calls. Deleting uses the `DELETE` method on the resource. Archiving uses `POST` with `/archive` appended.

For the single secret, the two candidates are:

```
DELETE /v1/vaults/{vault_id}/credentials/{credential_id}           # DeleteCredential
POST   /v1/vaults/{vault_id}/credentials/{credential_id}/archive   # ArchiveCredential
```

For the vault, they are:

```
DELETE /v1/vaults/{vault_id}           # DeleteVault
POST   /v1/vaults/{vault_id}/archive   # ArchiveVault
```

The team chooses to archive the credential, so it sends the `POST` request with the `anthropic-beta: managed-agents-2026-04-01` header. From the Python or TypeScript SDK the equivalent method is `client.beta.vaults.credentials.archive`, and its counterpart is `client.beta.vaults.credentials.delete`. When the time comes for the vault, the choice is between `client.beta.vaults.archive` and `client.beta.vaults.delete`, or `client.Beta.Vaults.Archive` and `client.Beta.Vaults.Delete` in Go.